**Q: Claude Code is warning me that Claude Opus 4.1 is retiring. We're on Bedrock, and I assumed the retirement only affected Vertex. Am I wrong?**

It affects both, on different dates. Claude Code 2.1.353 (December 18, 2026) added retirement warnings for Claude Opus 4.1. That release gave January 8, 2027 as the model's retirement date on Bedrock and noted that it had been retired on Vertex on September 14, 2026. The Bedrock date is the one that applies to you. To move off Claude Opus 4.1, run this command in Claude Code and switch to another model:

```text
/model
```